An agent that still consults its advisor model after an update meant to remove it was probably sent a `multiagent` block that left `advisor` out. In Claude Managed Agents (beta), that omission keeps the advisor. Removal has to be stated, and for an agent whose `multiagent` type is already `multiagent_20261001` (not the older `coordinator` type) the update carries:

```json
"multiagent": {
  "type": "multiagent_20261001",
  "advisor": {"type": "disabled"}
}
```